**The appended-assistant form of a `fallback_credit_token` retry**

The appended-assistant form is one way to redeem a `fallback_credit_token`, the code that a refused request in the beta Claude Messages API can return in `stop_details`. The retry repeats the original request body and adds one `assistant` message. Its content is the partial text, with any trailing whitespace stripped from the final text block, and the paired server-tool blocks streamed before the refusal. Requests with `output_format` set or with forced `tool_choice` cannot use this form.

```json
{
  "messages": [
    {"role": "user", "content": "<original prompt>"},
    {"role": "assistant", "content": "<partial text>"}
  ],
  "fallback_credit_token": "<token>"
}
```